Coefficient SuperAgent, a business data agent in the Claude marketplace, lets users run their team's Playbooks, which its listing describes as being for work that a user repeats. It also lets a user share an answer or a chart through two channels, Slack and email. Before anything is shared, Claude asks the user to confirm.